A user asks Claude for yesterday's sales total at a particular shop, and that figure is something Claude does not have. No amount of reasoning before the reply will make the number known. Reasoning ahead of an answer helps with steps, as in analysis or agent work, but it contributes no fact that Claude is missing. This limit applies to the Claude API feature named thinking.